**Voyage AI's `encoding_format` argument**

`encoding_format` is an optional string argument of Voyage AI's HTTP embeddings API that sets the format in which embeddings are encoded. Anthropic's Claude Cookbooks embeddings guide says Voyage "currently supports two options." When the argument is not specified it defaults to `None`, and the embeddings are represented as lists of floating-point numbers. When it is set to `"base64"`, the embeddings are compressed to Base64 encodings.